Noor is a product manager preparing a bug report about a checkout screen running on her laptop. She wants a picture of the whole page, its content as the browser has it, and a list of every button.

The webapp-testing skill in Anthropic's anthropics/skills repository shows three Playwright calls for inspecting the rendered DOM, the page's element structure after loading:

```python
page.screenshot(path='/tmp/inspect.png', full_page=True)
content = page.content()
page.locator('button').all()
```

The first line saves a full-page screenshot to `/tmp/inspect.png`. The second stores the page content in a variable. The third gets all the buttons on the page.

In the skill, this inspection opens the reconnaissance-then-action pattern: Claude identifies selectors from the results and then executes actions with them. On a dynamic app, `page.wait_for_load_state('networkidle')` has to come before these calls so the JavaScript has executed.